**What does `/change-request` output look like?**

The change-request skill in Anthropic's Operations plugin (repository anthropics/knowledge-work-plugins) has an output template that is a markdown document. Its header carries the title, requester, date, priority and status:

```markdown
## Change Request: [Title]
**Requester:** [Name] | **Date:** [Date] | **Priority:** [Critical/High/Medium/Low]
**Status:** Draft | Pending Approval | Approved | In Progress | Complete
```

Priority is Critical, High, Medium or Low, and status is Draft, Pending Approval, Approved, In Progress or Complete. Eight headings follow in this order: Description, Business Justification, Impact Analysis, Risk Assessment, Implementation Plan, Communication Plan, Rollback Plan and Approvals Required.